Roughly 90 seconds of tolerance is what a federated Claude API client gets when the token endpoint cannot be reached two minutes ahead of expiry. During that stretch the Anthropic SDK carries on with the access token in its cache. Once only half a minute remains, the token is considered unsafe to rely on, and an unsuccessful exchange results in an error. Workload Identity Federation calls the earlier point the advisory refresh and the later one the mandatory refresh.